Without measurement, a developer can only guess whether a prompt for Claude works well. Running automated tests against the prompt replaces that guess with objective metrics on its effectiveness. This practice is called prompt evaluation. It answers the question "is this prompt effective?" with data, whereas prompt engineering addresses how to write and improve the prompt.